**Q: My Claude Managed Agent uses a couple of MCP servers, one third-party API key and a mounted GitHub repo. Where do all these secrets go, and when?**

Set them up at session time, once the agent config is settled, because credentials bind at `sessions.create()`. Each kind has its own place:

- **MCP servers:** use a vault, which is the platform's credential store. Reuse an existing one or make one with `vaults.create()`, then call `vaults.credentials.create()` for each MCP server the agent declares.
- **API keys the job uses:** store them as `environment_variable` credentials.
- **Repository mounts:** supply an `authorization_token` for each `github_repository` mount.

For your setup that comes to one credential per MCP server, one `environment_variable` credential for the API key, and one `authorization_token` for the repo.